# Personal Finance in Claude: What It Is

Personal Finance in Claude is a feature of Anthropic's Claude product that links a person's bank and card accounts to Claude so the person can ask questions about their own money. Anthropic announced on November 5, 2026 that the feature was available in beta, for individual accounts.

Questions do not need a special format. A user asks in their own words, and Claude builds its answer from the balances and transactions in the connected accounts. The replies come in everyday language, and when a financial term is unfamiliar, Claude can explain what it means.

Beyond answering questions, the feature can do several kinds of work with the account data. Adding up spending across more than one account is one of them. It can also point to a charge that hit twice or to a bill that has crept up. Two of its abilities produce something to look at: a spending chart and a calendar of what's due.

One limit defines the whole feature. Its access to accounts is read-only, which means it can look at the information but cannot act on the money behind it. Personal Finance can't move funds, can't manage them, and can't invest them. A user who learns from Claude that a charge hit twice has found the duplicate, but the money in the account stays where it was, because the feature has no ability to shift it.